**My script marks a Claude model as dead once its `retires_at` date is behind us. That's safe, right?**

No, that check can give the wrong answer. In the Claude API Models response, `retires_at` is only the scheduled retirement date. When a `deprecated` model shows a date in the past, its retirement is overdue, which does not mean that it has happened.

Test the `lifecycle` field instead, because it is the retirement signal. A value of `retired` means that the model is no longer available and inference requests naming it fail, while `deprecated` means that it remains callable for organizations with existing access. Note that `GET /v1/models` includes retired models only when you request `retired` explicitly through the `lifecycle[]` query parameter.